One sentence from legal asked for two different outcomes, and the trust-and-safety engineer who hand-coded it kept only the stricter one. Now he wonders how a compiler should treat a request like "send these to review everywhere, but reject them in one state."

The Claude Cookbook guide "Content policy enforcement with Claude" runs this case in Python with synthetic data:

```python
addition = compile_single_rule(
    "Sign-up bonus offers greater than $1000 must be flagged for review, "
    "and in New Jersey they are blocked outright.",
    active,
    schema,
    context_schema,
)
```

In the guide's run, the sentence compiled to two rules. Both share the same trigger, `when`: `signup_bonus_over_1000 eq true`. Their scopes, which decide where a rule applies, are opposites. The `flag` rule is scoped to `not state eq "NJ"`, and the `block` rule is scoped to `state eq "NJ"`. The compiler is told not to collapse or drop any part of a sentence. These rules illustrate the pattern and are not real advertising requirements.